**Passing tool objects directly with the Python SDK**

Tool objects could be passed straight to four methods of the Anthropic Python SDK from 2026-09-10: `messages.create`, `parse`, `stream` and `count_tokens`. The release was version 1.5.0. It also introduced two errors for credentials, `IdentityTokenFileError` and `CredentialsError`, and put a `to_param()` method on both message classes, shown below. Credential token providers that are async gained support five days later, on 2026-09-15, in version 1.6.0.

```python
message.to_param()       # Message.to_param()
beta_message.to_param()  # BetaMessage.to_param()
```